**My own Zoho Books connector works, but there's also a `small-business:zoho-books` entry showing as unauthorized. I assume Claude should still treat Zoho Books as connected?**

Yes. The month-end-prep skill in Anthropic's small-business plugin has a fallback path for "Zoho Books not connected", and its Zoho Books reference says to take that path only when no Zoho Books entry works at all. An unauthorized `small-business:zoho-books` entry sitting beside your own live Zoho Books connector counts as connected, so Claude should call your entry instead of falling back to asking for report exports. This follows the rule titled "One connector, two registrations" in the plugin's `shared/connector-neutrality.md` file.